After each race, a marathon timing company has Claude turn chip readings into published results. The procedure is described in flowing prose, the duplicate-bib check occasionally gets missed, and the developer can't tell how far a run has progressed.

When instructions like these live in an Agent Skill, a package of guidance that Claude loads from `SKILL.md`, Anthropic recommends writing complex operations as a workflow of clear, sequential steps. Clear steps prevent Claude from skipping critical validation. A particularly complex workflow should also provide a checklist that Claude copies into its response and checks off as it goes:

````markdown
Copy this checklist and track your progress:

```
Task Progress:
- [ ] Step 1: Import chip readings
- [ ] Step 2: Check for duplicate bibs
- [ ] Step 3: Rank finishers by category
- [ ] Step 4: Verify totals
```
````

Both Claude and the developer can follow progress from the checked boxes.